**File-based managed policy in Claude Code**

File-based managed policy is the mechanism in which Claude Code reads an organization's settings from a system directory on each machine. It is made up of `managed-settings.json`, an optional `managed-settings.d/` directory, and `managed-mcp.json`. The directory depends on the operating system:

* macOS: `/Library/Application Support/ClaudeCode/`
* Linux and WSL: `/etc/claude-code/`
* Windows: `C:\Program Files\ClaudeCode\`

The legacy Windows path `C:\ProgramData\ClaudeCode\managed-settings.json` is not read.